**Which UI components does the shopping agent in anthropics/commerce-agents ship with?**

Eight built-in presentation components come with the shopping agent, defined in `shopping_agent/enrichment.py` (the full path in the reference repo is `shopping-agent/core/shopping_agent/enrichment.py`). In this repo a presentation component is a tool that the model calls to put a card on the frontend: the model chooses the ids and their order, and the server fills in facts such as titles and prices. The shopping set is `present_products`, `present_comparison`, `present_plan`, `present_guide`, `present_order_status`, `checkout`, `present_suggestions`, and `present_disclosure`. The last of these is conditional, since it is registered only with `enable_disclosures`.